**Every month I explain our LinkedIn ad performance to people who don't live in Campaign Manager. I heard LinkedIn Ads Skills by PaidSync.ai can compare a period with both our target and the period before. Is that so?**

Yes, that is the job of `linkedin-results-recap`. This skill in LinkedIn Ads Skills by PaidSync.ai, a Claude marketplace plugin, writes a recap of LinkedIn ads results for a period in plain words. It reports spend, leads and website conversions against target and against the previous period. The recap also explains what moved those numbers and identifies which campaigns, ads and audiences were responsible.